Eleven tools give Claude its connection to Pendo for product and user insights. Two have names beginning with "account" (`accountMetadataSchema` and `accountQuery`), and two have names beginning with "visitor" (`visitorMetadataSchema` and `visitorQuery`). The remaining seven are `activityQuery`, `guideMetrics`, `list_all_applications`, `pes`, `searchEntities`, `segmentList`, and `sessionReplayList`. Together they make up the tool set shown for the Pendo connector in the Claude marketplace.